Trying out a revised system prompt in a single Claude Managed Agents session does not require a second agent. The `model`, `system` and `tools` settings belong to the agent, the persistent object that sessions refer to, but a session is able to replace them. Such a replacement is scoped to the session that makes it and does not carry over to others. It is expressed through the session's `agent` parameter, in the form named `agent_with_overrides`.